**To simplify our code, I want one scope string for every customer, old and new, listing all three billing-related scopes. Any problem with that?**

That request fails. For a Linked billing app (beta, Claude Platform OAuth), the deprecated scope `org:billing_attribution` must be sent alone. A pushed authorization request that pairs it with `billing:attribution`, with `offline_access`, or with both gets `invalid_scope`.

```
org:billing_attribution billing:attribution offline_access  -> invalid_scope
org:billing_attribution billing:attribution                 -> invalid_scope
org:billing_attribution offline_access                      -> invalid_scope
```

When a request needs the deprecated scope, make it the only scope. When the goal is to give a customer their own tokens, leave it out and ask for `billing:attribution offline_access`, after turning on `billing:attribution` and **Offline access** on the app's **Permissions** tab and confirming that the app has a default workspace.